No key string has to appear in TypeScript code that talks to the Claude API, and none should be hardcoded there. Credentials can live in an environment variable, either `ANTHROPIC_API_KEY` or `ANTHROPIC_AUTH_TOKEN`, or in a profile made by running `ant auth login`. The call that picks them up is the SDK's argument-free constructor, `const client = new Anthropic();`, which is the preferred form for local development.